The Trellis plugin, listed in the Claude marketplace as "Trellis - Claude for Trial Court Litigators", gives Claude direct access to a dataset of U.S. state trial court records. Its listing describes this as "the largest state trial court dataset in the U.S." and names four kinds of material that it includes: dockets, rulings, verdicts and filings. The size claim is the listing's own.